A ski-resort concierge bot serves one region through Amazon Bedrock and another through Google Cloud Vertex AI, both on Claude Opus 5.5. Its developer saved request logs from each and wants to learn which conversations lost Claude's earlier reasoning after old messages were trimmed.

The relevant mechanism is preserved thinking: a `thinking` block stays valid only while the `system` prompt, the `tools` and the messages before it are unchanged. Anthropic's replay script for it, `drop_block_probe.py`, won't help with these logs. It is first-party only, authenticates against `/v1/messages`, and cannot replay captures taken on Bedrock or Vertex AI.

On those two platforms the developer sends the requests with the account's own client and reads `input_transformations` in each response, where a dropped block appears as a `thinking_dropped` entry. Platforms that offer the related betas use the same names but take them differently, so each platform's own documentation should be checked.